The beta header value `mcp-client-2026-11-21` is the one used for reaching private Model Context Protocol (MCP) servers from a Claude Platform workspace through MCP tunnels. Zero data retention (ZDR) is not available for this feature: MCP tunnels, a research preview on the Claude API, are classed as not eligible for it.